**Is a streamed tool-use reply always a single block?**

*My parser for Claude Messages API streams assumes one content block per response: either text or a tool call. It broke on a weather request. What did I get wrong?*

The one-block assumption. A streamed response can hold several content blocks, one after another, and each begins with its own `content_block_start` event and carries its own `index`. In a sample `claude-opus-5` weather response, index 0 is a `text` block that builds up to "Okay, let's check the weather for San Francisco, CA:", and index 1 is the `tool_use` block, which represents the tool call:

```sse
event: content_block_start
data: {"type":"content_block_start","index":0,"content_block":{"type":"text","text":""}}

event: content_block_start
data: {"type":"content_block_start","index":1,"content_block":{"type":"tool_use","id":"toolu_01T1x1fJ34qAmk2tNTrN7Up6","name":"get_weather","input":{}}}
```

The events between those two are omitted here. Use each delta's `index` to apply it to the right block.